**Q: Is there a way to make sure tool calls match my schema in the Claude Messages API? And while I'm at it, can a tool definition carry caching settings or sample inputs?**

A custom `Tool` in the Claude Messages API has an optional field for each of those. Setting the boolean `strict` to true guarantees schema validation on tool names and inputs. The `cache_control` field, of type `CacheControlEphemeral` or null, creates a cache control breakpoint at that block. The `input_examples` field takes an array of maps.

```json
{
  "name": "get_weather",
  "input_schema": {
    "type": "object",
    "properties": { "city": { "type": "string" } }
  },
  "strict": true,
  "input_examples": [{ "city": "Lisbon" }]
}
```

All three can be omitted from a tool definition.